`meetingsdk-headless-linux-sample` is Zoom's official sample of a headless Linux bot with Docker, and it belongs to the Meeting SDK. A second headless repository, `videosdk-linux-raw-recording-sample`, belongs to the Video SDK and is described as Linux headless raw data capture. Both are hosted under github.com/zoom and are included in the list of official Zoom samples in the Zoom plugin of Anthropic's knowledge-work-plugins repository.